**Switching Claude Approvals from observe mode to enforcement**

Claude Approvals, a check on GitHub pull requests that reports who still has to approve, moves from observe mode to enforcement in four ordered steps:

1. Delete the `mode: observe` line from the policy file and merge that change.
2. Rerun Approvals on open pull requests.
3. Require the **Claude Approvals** check in GitHub.
4. Confirm that Approvals blocks a merge.

Open pull requests stay out of the merge queue until step 2 has covered them.